**Self-test with answers: large tool outputs in a Go agent**

*Scenario.* An engineer writes a research agent with the Go SDK and `claude-opus-5-6`. It uses the tool runner, the beta helper that runs tools when Claude calls them and handles the request and response cycle. A tool stored in `searchDocuments` returns long passages of text.

**1. Why consider `cache_control` for this tool?**
The marker enables prompt caching on a tool result. It pays off especially when a tool hands back a lot of data, as a document search does, and you want that data cached for subsequent API calls.

**2. Can the engineer set it on the `tool_result` block that the runner creates?**
No. The Go runner exposes no hook for that outer block. The handler sets it on the content block it returns, where `passages` is the search output:

```go
return anthropic.BetaToolResultBlockParamContentUnion{
	OfText: &anthropic.BetaTextBlockParam{
		Text:         passages,
		CacheControl: anthropic.NewBetaCacheControlEphemeralParam(),
	},
}, nil
```

**3. What two arguments create the runner, and what does running it return?**
`client.Beta.Messages.NewToolRunner` takes a slice of `anthropic.BetaTool` and an `anthropic.BetaToolRunnerParams`, which holds the model, token limit and messages in `BetaMessageNewParams`. `RunToCompletion` returns the final message and an error.

```go
runner := client.Beta.Messages.NewToolRunner(
	[]anthropic.BetaTool{searchDocuments},
	anthropic.BetaToolRunnerParams{
		BetaMessageNewParams: anthropic.BetaMessageNewParams{
			Model:     anthropic.ModelClaudeOpus5_6,
			MaxTokens: 1024,
			Messages: []anthropic.BetaMessageParam{
				anthropic.NewBetaUserMessage(anthropic.NewBetaTextBlock(
					"Summarize what our archive says about tidal power",
				)),
			},
		},
	},
)

finalMessage, err := runner.RunToCompletion(ctx)
if err != nil {
	log.Fatal(err)
}
fmt.Println(finalMessage)
```

**4. A colleague wants the same agent in Rust. Which runner call is the equivalent?**
None exists, because the Rust SDK has no tool runner. The colleague writes the manual tool-use loop instead.